# Postmortem: the report job that never came back

**Summary.** An analytics assistant on the Claude Messages API, using `claude-opus-5-5`, ran a long reporting job through async tools. This stable feature lets an application answer a slow tool call at once with a `tool_result` block marked `status: "running"` and deliver the outcome later. The job finished, but its output never reached the conversation.

**What happened.** The application sent the running result. Claude told the user that the report was underway and ended its turn. The application then dropped the call from its list of pending work, so nothing was watching for the job's output.

**Wrong assumption 1: the end of a turn closes the call.** It doesn't. Whether Claude ends its turn or calls the wait tool (the application-declared tool for pausing until a result arrives), the slow call stays running until a later message carries its outcome. A call ends on a final result, meaning any `tool_result` block for it that lacks `status: "running"`. None was sent.

**Wrong assumption 2: the API would notice.** The team expected a timeout or a list of unfinished calls. The Messages API offers neither. It measures no timeout, doesn't report which calls are running, and keeps no connection open during a wait. What it knows about a call's state comes only from the conversation.

**Fixes.** The application now keeps each call in its pending list until it has sent that call's final result. Running the work, tracking calls, waiting and sending results are all its jobs. The team also noted an alternative: with async tools in Claude Managed Agents, Anthropic runs the tool loop.